**Q: Our RTMS stream was running fine, then a second connection opened from our backend and the first one was cut off. Why would that happen?**

Zoom Realtime Media Streams (RTMS) allows only one connection, and a new connection kicks out the existing one. The `zoom-rtms` skill, included in the partner-built Zoom plugin of the GitHub repository anthropics/knowledge-work-plugins, puts this first in its table of critical gotchas, and its remedy is to track active sessions in your backend. One cause of a second connection appears in the same table: if your webhook handler delays its 200 response, Zoom retries the webhook, which creates duplicate connections.